`limited` cloud sandboxes in Claude Managed Agents restrict what sandbox code can do with the Claude API, which rejects some of the calls made from them. Until December 14, 2026, the API accepts many of the calls that are documented as failing from limited sandboxes, so affected code may appear fine. Move those calls out of the sandbox before that date. Managed Agents is in beta, and its beta header is `managed-agents-2026-04-01`.